**Why a two-minute limit did not cut off a long answer**

Tomás, who builds a report generator on the TypeScript Agent SDK, wanted requests to give up quickly. He set a two-minute limit, then watched one answer stream for longer than that without being stopped, and he suspected a bug.

The variable he set, `API_TIMEOUT_MS`, worked as designed. It defines how many milliseconds each API request attempt may wait for the response headers. Once the headers arrive, it places no limit on how long the streaming response runs. The default is `600000`, and one value covers the main loop and all subagents.

```typescript
options: {
  env: { ...process.env, API_TIMEOUT_MS: "120000" },
}
```

This `query()` option shortens only the wait for a response to begin. A body that stops streaming after the headers is handled by Claude Code's separate stream watchdog, configured with `CLAUDE_STREAM_IDLE_TIMEOUT_MS`.